Two engineers at a media company edited the same MCP (Model Context Protocol) tool for copying files between storage locations. One exposed the origin in a header named `Region`, the other exposed the destination as `region`. The reviewer, Lukas, is unsure whether the different capitalization keeps them apart.

It does not. SEP-2243 (created 2026-02-04, status Final) requires every `x-mcp-header` value, the annotation that mirrors a parameter into an `Mcp-Param-{name}` HTTP header, to be case-insensitively unique among all such values in the tool's `inputSchema`. HTTP header names are case-insensitive, and `Region` and `region` count as duplicates. Lukas asks for distinct names in `properties`:

```json
{
  "from_region": { "type": "string", "x-mcp-header": "FromRegion" },
  "to_region": { "type": "string", "x-mcp-header": "ToRegion" }
}
```

Left as duplicates, the tool would have to be excluded from the `tools/list` result by clients using Streamable HTTP. The proposal reflects the design as accepted; the current MCP specification governs.